The workspace ID that an application sends is what separates customers on Claude Models on Google Cloud (Anthropic managed) when each customer has a workspace. Identity and access management (IAM) doesn't draw that line, because IAM roles are granted on the Google Cloud project and cover every workspace inside it. The application therefore has to name the right workspace, which a request does in its base URL.